An office manager at a veterinary clinic, Noor, is setting up a Claude Team plan between phone calls. She has entered the clinic's address, a box for the tax number has appeared, and she is copying a long string of characters from an old letter. She wants to know what has to happen before she can move on.

In Claude Team plan signup, that box is the optional Tax or VAT ID field, which appears when the address entered is eligible for tax purposes. Once Noor types an ID into it, she can proceed with the signup if the ID is entered correctly. It is therefore worth comparing what she typed with the clinic's records, character by character, before continuing. With a correct ID in the field, she carries on with the rest of the signup.